A Windows user who hits `running scripts is disabled on this system` with an npm install of Claude Code, and who prefers to leave PowerShell's execution policy as it is, has two choices. The policy blocks the `.ps1` launchers that npm creates, so both choices avoid those files. One is to install with `irm https://claude.ai/install.ps1 | iex` instead of npm, because that installer delivers a binary. The other keeps npm and calls the equivalent launchers that fall outside the policy, which are `npm.cmd` and `claude.cmd`.